**Five minutes, an afternoon, a glance**

Three amounts of time illustrate how model and effort combine in Claude Code. A whole afternoon lets a strong generalist read, run and recheck everything, though with less instant recognition of familiar problems; that is Sonnet at high effort. Five minutes with a seasoned expert yields outside patterns and known gotchas but a hasty read of the code; that is Opus at low effort. A glance from a specialist that catches what others stuck on the problem missed stands for Fable, even at low effort. The comparison is Lydia Hallie's, from July 7, 2026.